**Why a channel's tools don't appear in your claude.ai account**

A user who sees Claude working with GitHub in a Slack channel won't find that connection in their own connector list on claude.ai. Likewise, an MCP server, skill or connector they added to their claude.ai or Claude Desktop account doesn't become part of the channel's setup. The two sets are kept apart because Claude Tag connectors, plugins and skills are attached to a scope (a channel, workspace or organization), while personal ones belong to the individual's account.